Revenue at a cosmetics exporter came in well above last year's figure, and the head of sales is asked by the board what caused it. A single total does not answer the question, so he asks the finance team to split it into causes.

The team uses the financial-statements skill from Anthropic's finance plugin (anthropics/knowledge-work-plugins). Its method, called variance decomposition, breaks a total variance into component drivers and names seven of them: the volume/quantity effect, the rate/price effect, the mix effect, new/discontinued items, one-time/non-recurring items, the timing effect and the currency effect.

New or discontinued items are those present in one period but not the other. One-time items are those not expected to repeat. The currency effect is the impact of FX (foreign exchange) rate changes on translated results, which is the driver to check for the exporter's foreign-currency sales.